**SEP-1303: the "before" Protocol Error response**

SEP-1303 is a Model Context Protocol (MCP) proposal, created 2025-08-05 with status Final, and it illustrates the behavior it set out to replace. In its "before" example, a model calls the `book_flight` tool through `tools/call` with a past `departureDate`. The MCP server rejects the request with a Protocol Error, meaning a standard JSON-RPC `error` response:

```typescript
request: {
  ...
  method: "tools/call",
  params: {
    name: "book_flight",
    arguments: {
      departureDate: "12/12/2024"  // Past date
    }
  }
}

response: {
  ...
  error: {
    code: -32602,
    message: "Invalid params"
  }
}
```

The SEP is a historical record of the accepted design, and the current MCP specification holds the authoritative requirements.